The SEP-2322 multi round-trip request flow and the task `inputRequests`/`inputResponses` mechanism both let a Model Context Protocol (MCP) server obtain client input, and SEP-2663 (Tasks Extension, created 2026-04-27, Final, with the current specification authoritative) separates them by timing. The multi round-trip flow is used on the original request, before a `CreateTaskResult` (the task handle) has been returned, for example to decide whether to proceed. The `inputRequests`/`inputResponses` mechanism is used during task execution, through `tasks/get` and `tasks/update`.